**Claude Code v2.1.248 and conversations resumed in a terminal**

Claude Code v2.1.248 is the dividing line for how agent view treats a conversation that is open elsewhere. Before that version, the only refusal was `already open in another running Claude session`. A conversation resumed in a terminal didn't count as open, so opening its row in agent view started a second Claude Code process that wrote to the same conversation. From v2.1.248, that case is refused with `Can't open — this session is running in another terminal`.